Lena, a sales analyst, packaged her forecasting routine for an AI agent and must now write the short summary at the top of the file. She worries that when a colleague asks about pipeline numbers, the agent won't realize her routine is relevant.

That summary is the required `description` field in an Agent Skills `SKILL.md` file. It cannot be empty and must be 1-1024 characters long. It should cover two things, what the skill does and when to use it, and it should include specific keywords that help agents identify relevant tasks. Lena writes:

```yaml
description: Builds quarterly sales forecasts from pipeline spreadsheets. Use when the user mentions forecasts, pipeline, quota, or revenue projections.
```

The first sentence states the function and the second states the occasion, using the words her colleagues actually type. It sits well under the 1024-character ceiling.